To attach Zoom's user and meeting context to a request in a Zoom App's backend, the server can read `req.headers['x-zoom-app-context']` and decrypt it before calling `next()`. Decryption happens only if the header exists, and it uses the app's client secret from an environment variable:

```javascript
req.zoomContext = decryptContext(contextHeader, process.env.ZOOM_APP_CLIENT_SECRET);
```

Here `contextHeader` holds the header value and `decryptContext` is the sample's decryption function. This pattern is the Express middleware sample in the partner-built Zoom plugin, published in Anthropic's knowledge-work-plugins GitHub repository.